The agenda of Code w/ Claude 2026 Tokyo placed talks on two named stages, the Founder stage and the Builder stage. It also listed a workshop, "Tool, skill, or subagent? Decomposing an agent that outgrew its prompt", with Karan Sampath of Anthropic. Demos and office hours ran all day. Attendees could drop by for a demo between sessions, while office hours required signing up in advance.